What was infringed, where the disputed material sits, and how to reach the person complaining: a copyright owner reporting a Claude user to Anthropic has to answer all three in writing. Describing the protected work is not enough without also describing the location of the allegedly infringing material on the platform. The claimant adds contact details, for example a postal address, telephone number and e-mail address. All three belong in the written copyright infringement claim.